A finance-minded founder, Beatriz, logs how much her Python agent spends so that she can chart it each week. She copied the logging code from a very early example, and on her installed SDK version it no longer finds the cost value in the response.

The field was renamed. Version 0.0.13 of the Python Claude Code SDK, the product that became the Claude Agent SDK in version 0.1.0, renamed `cost_usd` to `total_cost_usd` in API responses. Code written for earlier releases looks for `cost_usd`, the old name. Beatriz searches her project for `cost_usd` and changes each place that reads the value from an SDK response so that it uses `total_cost_usd`. The new name applies to version 0.0.13 and later.